**Which tool matches which need? A guide to the Microsoft Clarity plugin**

The Claude marketplace lists a plugin called Microsoft Clarity, billed as an "MCP Server for Microsoft Clarity". By the listing's own account, the extension connects AI systems with Microsoft Clarity and opens up three areas: project analytics, documentation and session recordings. It comes with three tools, and each tool's name points to one of those areas. The pairings below follow from the wording of the names.

*If the need concerns project analytics,* the matching name is `query-analytics-data`. Analytics comes first in the listing's description of what the plugin provides, although this tool appears last among the three.

*If the need concerns documentation,* look to `query-documentation-data`. Its name follows the same pattern as the analytics tool, with `query` at the start and `data` at the end, so the middle word is the one that tells the two apart.

*If the need concerns session recordings,* the relevant tool is `list-session-recordings`. It is the only one of the three whose name starts with `list`, and it heads the tool list on the marketplace page.

Anyone who decides that these areas fit their work will find an "Add to Claude" link on the Microsoft Clarity plugin's marketplace page, which opens in a new tab.